**`document` blocks in Claude API version `2026-10-21`**

A `document` block is a content block that carries a document in a Claude Messages API request. Under API version `2026-10-21`, it can't be placed directly in an `assistant` message: such a request returns a 400 error. Documents go in `user` messages instead. The restriction concerns direct placement only. A document nested inside another block, for example within a web fetch tool result that Claude returned, is still accepted. The rule also covers token counting and requests in Message Batches created with `2026-10-21`.